**Attach simulator** is the control to click when the iOS Simulator pane in Claude Code Desktop isn't showing a device yet. The arrow next to it lets you pick a specific simulated device, and picking one that is shut down boots it. If Xcode or its simulators are missing, the pane shows setup steps instead and checks them off as you complete them. The pane is in public beta on macOS.